Access Transparency, the Claude Platform feature that records human access to an organization's data by Anthropic personnel, is available to eligible customers. An organization learns whether it is eligible by reading its contract terms or by contacting its Anthropic account representative. The feature has no self-service off switch: it can't be turned off in the Claude Console, and it can't be turned off through the API.